To have Claude invent test values for your own prompt, you first mark the parts of the prompt that change. In the Claude Cookbook's Python recipe for generating synthetic test data, you paste your prompt template in as a string and put double curly brackets around each placeholder, for example `{{DOCUMENTS}}` or `{{QUESTION}}`. The notebook's own helper `extract_variables`, which matches those brackets with a regular expression, then reports the names it found.

```python
variables = extract_variables(prompt_template)
print("\nIdentified variables:")
for var in variables:
    print(f"- {var}")
```

With the two placeholders above, the output lists `DOCUMENTS` and `QUESTION`.